A campground's booking assistant has its entries on quiet hours and firewood loaded into a Claude prompt, inside `<kb>` tags. The developer wants a quick look at how Claude handles those entries without typing out camper questions by hand.

Claude can supply the questions itself. Anthropic's IT support example of retrieval, where answers are grounded in a fixed information set, ends its prompt with a self-test line:

```text
Write some test questions for yourself and answer them using the knowledge base, just to make sure you understand how to use the knowledge base properly.
```

That knowledge base held two entries, one on resetting an Active Directory password and one on connecting to a VPN. Claude responded with two simulated user questions and answered one from each entry, in the requested response format.

The campground developer can append the same line after the entries and format, then read the sample exchanges.